The Amplitude MCP server is the component that, according to its Claude marketplace listing, integrates AI assistants with a user's product data. The listing names five kinds of Amplitude content that the server covers: charts, dashboards, experiments, feature flags and metrics. Users can search, analyze and query each of these directly from their AI interface.